An events company needs thousands of attendee survey answers sorted into themes before a morning meeting. Its script sends one answer per Claude API request and waits for each reply before sending the next. Nobody watches individual replies; only the finish time of the whole job matters.

Two changes suit such a job. First, run the independent tasks concurrently instead of one after another. Second, where the task allows it, pack several answers into a single request. With both in place, the job's time is bounded by the API's rate limits.

Packing needs a check, because it changes what the model reads: a request now holds many answers where it used to hold one. The developer should run the packed version through an eval, a fixed set of scored test cases, and compare quality per item.